**Q: I figure I should tidy up my notes into a clean, ordered write-up before running `/process-doc`, or the result will be poor. True?**

The skill's own advice is the opposite. The first tip in the `/process-doc` skill, from Anthropic's Operations plugin, is "Start messy", and it reads: "You don't need a perfect description. Tell me how it works today and I'll structure it." Your part is to explain how the process currently runs, and the skill has Claude do the structuring. The structure comes from the skill's template for a standard operating procedure (SOP), which has sections such as Purpose, Scope, Process Flow and Detailed Steps.